# Troubleshooting: Bedrock shows EFS as `enabled`, but no bucket is connected

**Applies to:** Enterprise Frontier Safeguards (EFS) on Amazon Bedrock, which is in beta.

**Symptom.** Amazon Bedrock reports EFS as `enabled`. The team has not yet connected an Amazon S3 bucket of its own and believes the setup is finished.

**Diagnosis.** The `enabled` status is not proof that EFS is running. EFS on Bedrock goes live only after you connect your own Amazon S3 bucket, and Bedrock can display `enabled` before that has happened.

**What is happening to the traffic meanwhile.** Until your bucket is connected, Bedrock keeps copies of your prompts and responses in storage managed by AWS. That arrangement does not count as EFS.

**Fix.** Connect an S3 bucket that you own. The instructions for setup and storage are in AWS's guide: https://docs.aws.amazon.com/bedrock/latest/userguide/anthropic-efs-enterprise-data-controls.html. That guide is also the right reference for keys and Safety Cases. Anthropic's other EFS pages describe the Claude Console, so they aren't the ones to follow for this fix on Bedrock.

**When a missing bucket is acceptable.** Claude Opus 5.6 has a conditional exception. Check how data retention works for Claude Opus 5.6 on Bedrock before setting up EFS for it. When AWS confirms that zero data retention is on for Claude Opus 5.6, that model needs no bucket. Without that confirmation from AWS, the exception hasn't been established, and the bucket remains the step that makes EFS live.